An editor plugin for embedded-firmware developers offers a dropdown of three Claude models for its autonomous coding mode. Its author hardcoded one thoroughness setting for all three and wonders whether that is right.

That setting is `effort` (`output_config.effort` in the Messages API), which trades thoroughness against token use. For agentic coding, where the model works through multiple steps with tools, the recommended starting level depends on the model. Claude Opus 4.7 starts at `xhigh`. Claude Sonnet 5.5 starts at `medium` for well-specified tasks and moves to `high` for harder or longer ones. Claude Sonnet 4.6 starts at `medium`.

A small Python lookup keeps the levels separate:

```python
starting_effort = {
    "claude-opus-4-7": "xhigh",
    "claude-sonnet-5-5": "medium",
    "claude-sonnet-4-6": "medium",
}
output_config = {"effort": starting_effort[model]}
```

All three models default to `high` on the Claude API, so each value has to be sent explicitly.